**Ran `claude mcp add --web` over SSH. No browser. Now what?**

Open the link that the command printed. Claude Code's `claude mcp add --web` adds a remote MCP (Model Context Protocol) server to your claude.ai account as a connector, and it usually launches claude.ai in your browser so you can finish there. In situations where no browser opens, SSH being one example, the printed link takes you to the same place.

Once on claude.ai, be sure you're using the account and the organization that Claude Code is signed in to. The command shows both when it has them, so compare its output with what you see on the site. The command is available with a claude.ai login from v2.1.330 on Pro, Max, or Ultra, and from v2.1.332 on Team or Enterprise.